How much code a Claude Managed Agents client needs for live previews depends on its SDK language. The job is the same everywhere: gather incremental text from `event_delta` events, then swap it for the authoritative `agent.message`. Outside three languages, that accumulate-and-reconcile logic is written by hand against the SDK's generated event types. Python, TypeScript and Go users can rely on the accumulator helper included in their SDKs.